**A local security policy edit does not last**

Changing a Windows device's local security policy to unblock Claude Desktop's virtual machine does not hold, because Group Policy overwrites the change. The edit belongs in the policy that sets the right. Find each Group Policy Object that defines **Log on as a service** for the devices running Claude Desktop and update all of them, and check **Deny log on as a service** for a conflicting entry. The entry to add to the first list, and to take out of the deny list, is `NT VIRTUAL MACHINE\Virtual Machines`.